# Which Claude Code Deployment Guide Fits Your Environment?

An administrator preparing Claude Code for an organization can choose among several reference guides listed on Claude Academy. This decision guide matches common situations to the resource that fits each one.

**You want guidance shaped to your own environment.** Use the deployment wizard. It poses a few questions about your environment and gives back a tailored Claude Code deployment guide.

**You want the general picture first.** Read the Enterprise deployment overview.

**Your question concerns a specific cloud platform.** Three platforms each have a dedicated Claude Code guide:

| Platform | Guide to open |
|---|---|
| Amazon Bedrock | Amazon Bedrock |
| Google Vertex AI | Google Vertex AI |
| Microsoft Foundry | Microsoft Foundry |

**Your question concerns infrastructure or access.** Four more guides are organized by topic rather than by platform:

| Topic | Guide to open |
|---|---|
| Dev containers | Development containers |
| Authenticating to Claude Code | Authentication |
| The corporate network | Enterprise network configuration |
| An LLM gateway | LLM gateway configuration |

More than one row can apply at once. An organization that uses Amazon Bedrock and also runs an LLM gateway has two relevant guides, one from each table. A team on Microsoft Foundry that develops inside containers would look at the Microsoft Foundry guide along with the Development containers guide.

When it is unclear which of these topics matter, the wizard is a reasonable first stop, since its output is based on the answers given about the environment.